**Availability and relocation both call for a second install**

A team whose only cluster might stop, and a team leaving an old host for a new one, need the same thing from a Claude Enterprise MCP tunnel: another place that serves it. In the first case the extra cluster or host stays, and the tunnel goes on serving if one location stops. In the second, the old location is removed once the new one has been added. Either way, what gets added is a separate install of the tunnel stack for the existing tunnel.